**Q: No mouse here. How do I get into an artboard in Claude Design, and back out?**

An artboard is one of the sections of a design's canvas, and it holds layers such as text, shapes, and images. Keep pressing Tab until you land on the artboard's title. Its name tells you where it sits, for example "artboard 1 of 7."

From the title you have two choices. Space selects the artboard, while Return (Enter on Windows) takes you inside it to its layers.

To get out, press Escape. That leaves the artboard but keeps it selected, so a second Escape is needed if you want to clear the selection too.